**Textbook passage: reading the per-task rows**

An evaluation yields one row per task before it yields a total, and the rows often explain what the total hides. Two Anthropic experiments on the Claude API illustrate this.

The first concerns speed. Claude Opus 5.5 worked through an internal set of 70 research-level physics problems, adapted from the CritPt benchmark and graded in a way that rules out comparison with published scores. The intervention was a clock such as `[elapsed 252s]` on each request, plus the sentence "Time matters here: do not spend time that can be avoided, and the earlier a correct result is obtained, the better." A single agent's average time dropped 14%. The rows show that one problem accounts for all of it: there, the unmodified agent spent about half an hour per attempt running code. The typical problem, meaning the median of per-problem ratios, was 7% faster and 4% cheaper, and the score fell 3.0 points out of 100 (95% interval 0.4 to 5.6 lower). For a team of agents, typical time shifted by 3% or less with no clear score change.

The second concerns prompts. In the first tau2-bench retail search run by the Claude API skill's `hillclimb` command, Claude Sonnet 5 at `low` effort was told to transfer to a human only when asked. The total was 71.9%. The rows showed all 3 targeted cases fixed and 10 others broken by a generic "say what you can and can't do" template, and the edit was reverted. The other edits gave no durable gain either. An order-lookup edit slid from 79.8% to 74.3% on fresh runs and stayed as cost-neutral, and a third, predicted to gain 0.5 tasks, never ran because the adoption gate was 2 tasks.